S&P Global's plugin for Claude names its intended audience in its Claude Marketplace listing. It says the plugin is built for financial professionals who need institutional-grade research and analysis, "grounded in the data that moves markets". The plugin's skills produce company tear sheets, industry transaction summaries and earnings call previews for those users.